With a demo due tomorrow, the solo developer of a gardening-advice chat wants season-long conversations to stop outgrowing the context window, and he has no time to tune settings.

Threshold compaction in the Claude Messages API summarizes older context automatically, and its smallest valid configuration has one field. It is in beta, so the request carries the `compact-2026-01-12` header. In the Python SDK:

```python
betas=["compact-2026-01-12"],
context_management={"edits": [{"type": "compact_20260112"}]},
```

`type` is required and must be exactly the string `"compact_20260112"`. The other three parameters are optional:

- `trigger` defaults to `{"type": "input_tokens", "value": 150000}`, so summarizing starts at 150,000 input tokens.
- `pause_after_compaction` defaults to `false`, so the response continues right after the summary.
- `instructions` defaults to `null`, so the model's default summarization prompt is used.

The request's `max_tokens` also caps the summary; on Claude Opus 5.6 it should be at least 16,000.